**Blank screen at launch on our corporate network: where should IT look?**

*I support Windows laptops on a managed network. Claude Desktop starts but sits on a stuck, empty screen. Restarting and updating didn't help.*

After a restart and an update check, two things remain to examine. First, on a managed network, confirm that the firewall allows the CDN hosts listed in the network access requirements.

Second, since these are Windows machines, open Event Viewer and look for crash logs under **Windows Logs → Application**. If you end up contacting support, include the desktop app version, the operating system, the exact error message, and relevant logs.